**Q: Compliance backlog is growing. Why not just hire more analysts?**

Anthropic's financial services guide to building autonomous AI agents argues that hiring doesn't hold up as an answer: as regulations evolve, "throwing more people at the problem becomes unsustainable." Its reasoning is that regulatory requirements get more intricate each year and manual compliance processes can't keep pace with them. Fines are the direct cost, but the guide points to a second one in how staff time is used. Compliance teams, it says, spend most of their time on repetitive checks, and that time is not going toward catching sophisticated threats.